**Schwab Advisor Services Connector for Claude: An Overview**

Schwab Advisor Services is a connector listed in the Claude marketplace. It is meant for advisors who custody with Schwab Advisor Services, and it allows them to connect information from Schwab Advisor Center® to Claude. The connector is for professional use only.

The business behind the connector carries the same name. Schwab Advisor Services™ provides custody, trading and the support services of Charles Schwab & Co., Inc. ("Schwab"), member SIPC. It provides these to independent investment advisors and to Charles Schwab Investment Management, Inc. ("CSIM").

According to the connector's listing, an advisor can ask questions in plain language instead of navigating multiple screens or reviewing accounts one at a time. The listing says that this makes three things easier: finding answers, preparing for client conversations and staying on top of business activity.

Two limits define the access that the connector gives. First, it is read-only. It covers information available through Schwab Advisor Center, including position details, transaction information, alerts and more. Second, it respects the user data access permissions that the advisor's firm has established.

Schwab's disclosures draw a line between the connector and the AI that receives the data. The Advisor Services connector is not an AI model, and it does not itself generate advice, recommendations or responses. Schwab describes it as "a connection layer that enables authorized users to retrieve authorized Schwab data for transmission to approved third-party tools and AI services."